A session gets picked up, and then Claude never replies to its first message. In a Claude Code self-hosted environment (public beta, Team and Enterprise plans), where cloud sessions execute on runners inside your network, check whether those runners connect to `api.anthropic.com` through a proxy. If they do, longer timeouts on the runner won't solve it. The change belongs on the proxy: configure it to forward one specific response as it arrives, the session's `/worker/events/stream` response.